**Q: Suppose a job sends 10 million input tokens and gets 1 million output tokens back. What would that cost on each latest Claude model?**

Multiply by the base prices, which are quoted per million tokens (MTok):

| Model | Input / MTok | Output / MTok | This job |
| :-- | :-- | :-- | :-- |
| Claude Fable 5.2 | $8 | $40 | $120 |
| Claude Opus 5.6 | $4 | $20 | $60 |
| Claude Sonnet 5.6 | $2 | $10 | $30 |
| Claude Haiku 5.5 | from $0.10 | from $0.50 | from $1.50 |

The Claude Haiku 5.5 figures are starting prices, so treat that total as a floor. Batch API requests are 50% off these base prices, which brings the same job to $30 on Claude Opus 5.6 and $15 on Claude Sonnet 5.6.